**My Claude API agent keeps piling up messages and will eventually run out of room. I saw "server-side compaction" mentioned somewhere. What does it actually do?**

Server-side compaction is a beta feature of the Claude API, turned on with the beta header `compact-2026-09-04`. It takes the older messages in your agent's conversation and replaces them with a summary that Claude itself writes. That summary is much shorter than the messages it stands in for.

The point is space. An agent's whole conversation has to fit in Claude's context window, and a long task keeps adding to it. Swapping the older messages for a short summary frees room, so the agent can carry on with the same task. The trade-off is that any detail the summary omits is gone from the conversation.